How should a single wrong count in an agent's curated memory be corrected? Asking for it during dreaming, with wording such as "fix the count in section Z" in `instructions`, usually has no effect, because a Claude Managed Agents dream is a synthesis pass over a memory store and past sessions. Dreams are a research preview on the Claude API. For a targeted edit to one memory in the output store, the tool to use is the Memory Stores API.